Setting up a self-hosted trace collector for a knitting-pattern assistant, a developer meets three different errors in a row and treats them all as "the server is down".

Each OpenTelemetry delivery error that the Claude API reports for a destination, the registered OTLP endpoint for spans, has its own likely cause. "Connection failure" indicates that the API couldn't connect to the endpoint. It's worth confirming HTTPS on port 443, since an OpenTelemetry Collector's OTLP/HTTP receiver listens on port 4318 by default. "TLS failure" indicates a TLS problem, for example with the endpoint's certificate. "Timeout" indicates that the endpoint didn't respond in time: it must complete the TLS handshake within 5 seconds and send response headers within 5 seconds, and each delivery times out after 10 seconds in total. The API retries all three later, a limited number of times.